Why might a worker stay with an idle session well beyond the default 60 seconds? In self-hosted Claude Managed Agents (beta), one explanation is the session's stop reason: while it is `requires_action`, the `ant` CLI worker leaves that time out of its idle count. Other idle time does accumulate, and reaching the limit makes `ant beta:worker poll` move on to the next work item or makes `ant beta:worker run` exit. The limit is set with `--max-idle`, which belongs on `run` whenever the poller uses an `--on-work` script.